**Resume in the server console**

**Resume** is the label that the console on a self-hosted Claude Managed Agents server uses for unpausing an agent. When the pause is an automatic one from risk detection, lifting it is restricted to administrators. The result may also be temporary, because the next risk detection check can pause the same agent again.